Kwame writes the backend for a recipe-planning service. He wants a meal tool on his JavaScript MCP server to show an interactive view in Claude, and he has started assembling the UI metadata by hand around his calls to `registerTool` and `registerResource`.

The server helpers in the MCP Apps SDK save him that work. An MCP App is interactive UI that an MCP server renders inside a Claude conversation. After installing `@modelcontextprotocol/ext-apps@^1`, the line that pairs with the `1.x` MCP SDK, he adds one import under his existing SDK imports:

```js
import { registerAppTool, registerAppResource, RESOURCE_MIME_TYPE } from '@modelcontextprotocol/ext-apps/server';
```

`registerAppTool` wraps the MCP SDK's own `registerTool`, and `registerAppResource` wraps `registerResource`. Both fill in the UI metadata for him. `RESOURCE_MIME_TYPE` is the exported MIME type that an MCP App resource must have. Each helper takes the `server` object as its first argument.